**`user_impersonation` for keyless Foundry**

`user_impersonation` is the Azure Cognitive Services delegated permission that an Entra app needs when the Claude Office add-in signs users in to Foundry without an API key. The keyless manifest sets `entra_scope=https://cognitiveservices.azure.com/.default`, a scope that targets Azure's Cognitive Services resource. Because the target is Azure's resource, the app identified by `graph_client_id` needs this delegated permission rather than an API that the organization exposes itself.